**Can Claude use an earlier tool's output in a later turn?**

*Say a request needs one lookup first and then a second tool that depends on it. With the Claude API, does Claude lose the first result by the time it gets to the second?*

It keeps access to that result through the conversation history. In a multi-turn tool loop, your code appends each of Claude's responses as an assistant message and each batch of tool results as a user message, then sends the list on the next call. The history therefore holds the complete context, including what earlier tools returned. Claude can build on those results, call different tools over several turns, and combine everything into a full answer to a complex request.